A high school history teacher remembers a worksheet on the Reconstruction era that she saved in MagicSchool last spring, and she asks Claude to find it and update it. With the MagicSchool Connector, listed on the Claude marketplace as MagicSchool AI, Claude cannot do that.

The connector is designed to be import-only. It can save new content that the user chooses to send into MagicSchool, and nothing flows the other way. It cannot read, search, retrieve or export existing MagicSchool documents, Resource Library items, chat history, student data, classroom data, connected school systems or district knowledge. Her old worksheet is an existing item, so it is out of the connector's reach. What she can do, if her organization has enabled the connector, is write a new worksheet with Claude and save that into her MagicSchool Resource Library.